Priya, a backend engineer, is building an integration that will go through Zoom sign-in many times, and she wants her own laptop app to catch the reply instead of copying values by hand. The partner-built Zoom plugin's OAuth guide, in Anthropic's knowledge-work-plugins repository, describes putting `ngrok`, a tunnel, in front of a local callback server:

```text
Local app: http://localhost:3000/oauth/zoom/callback
Public redirect URL: https://your-subdomain.ngrok.app/oauth/zoom/callback
```

The guide calls this the best match for the real OAuth flow because her own app receives the callback directly. She can inspect requests locally, keep her app logic in one place, and exchange the code for tokens automatically. In return, she must run both the local server and the tunnel, which is slightly more setup than a capture-only endpoint. She is also exposing a local service to the internet, so the guide says to keep the callback narrow and temporary.